Running out of output tokens has two different results in a Python manual streaming tool loop for the Claude API. A truncated turn with text alone leaves through the earlier "no `tool_use` blocks" exit and raises nothing. A truncated turn with tool calls is treated as an error, because the SDK parses the incomplete input into a partial object that appears fine and must never be executed.

```python
raise RuntimeError("tool input truncated; retry with a higher max_tokens")
```

Sending the request again with a higher limit fixes the problem. The line above runs when tool blocks exist and `response.stop_reason == "max_tokens"`.